A sports analytics programmer plans to run slow image analysis directly inside the function that fires whenever a video frame arrives, and to shut everything down from another such function when a session ends. His reviewer asks whether either idea is safe with the Zoom Video SDK for Linux.

Neither follows the thread-safety rules in the Zoom plugin's video-sdk/linux skill. Callbacks, the functions that the SDK invokes to deliver events and data, run on the SDK's internal threads. Three rules accompany that fact. Heavy operations do not belong in callbacks. Asynchronous processing should go through message queues. And `cleanup()` must not be called inside a callback.

For his design, a callback such as `onRawDataFrameReceived` should place the frame's work on a message queue and leave the analysis to other code, and the `cleanup()` call moves somewhere outside every callback.